Part B of the `binder-gauntlet` skill, the "developability profile", is to be run on both the reference proteins and the user's designs when reproducing the Binder Gauntlet developability comparison. The back-tests page asks for the resulting ranges to be reported side by side, with a statement of which structure columns come from predicted structures and which from experimental ones.